To save a database lookup, Lucia appends the customer's email address and an API key to the link that her server sends when someone connects a shipping account. Her landing page simply reads both values from the query string.

Her server implements the Model Context Protocol (MCP), and the link travels in a URL mode elicitation request, in which a server asks the client to direct the user to an external address. MCP version 2026-07-28 forbids her shortcut: a server MUST NOT include sensitive information about the end user, including credentials or personally identifiable information, in the URL that it sends to the client.

Lucia removes both values from the link. In their place she follows MCP's external authorization pattern, in which the server stores internal state binding the elicitation request to the user's identity. Her server also verifies who opened the URL before accepting information.